Should a connector grant access without asking when a request seems to come from Claude? No. The permission screen, where a person allows an OAuth client to access their account with you, always appears in connector sign-up with Claude, a Beta Service. A client other than Claude might be behind the request, and this screen is where the person finds that out. The reason traces back to the parameter `idp_hint=claude`: anyone can add it, so it proves nothing about the person or the client.